**`workspace:manage_tunnels` scope after upgrading from chart 1.x**

`workspace:manage_tunnels` is the scope a federation rule needs for programmatic access with current versions of Anthropic's Helm chart for Claude Platform MCP tunnels, a research preview feature. The federation rule is what the chart's setup component relies on when it authenticates through Workload Identity Federation. When upgrading from chart 1.x, change the rule's scope from `org:manage_tunnels` to `workspace:manage_tunnels`. This edit is made in the Claude Console.